A plant manager scans a list of machines ordered by breakdowns and sees an old bandsaw at the very bottom with nothing recorded against it. She is about to cite it as the most dependable machine on the floor, until someone mentions that nobody has ever logged work on it.

The bad actor mode of the breakdown-diagnosis skill in the Claude for Manufacturing plugin guards against this mistake. It holds that an asset with no history is not a good actor; it is unreported. The skill tells Claude not to let a machine with no maintenance records sit at the bottom of the ranking implying reliability. Claude is to list unreported assets separately and say so, following the plugin's shared file `absent-is-not-zero.md`. The bandsaw would appear in that separate list, marked as lacking records rather than as trouble-free.